Sara Wilson has inherited a database from a colleague who left, and she wants a review of its table definitions that points to reasons she can check. The ClickHouse Best Practices plugin for Claude has a skill named clickhouse-best-practices, whose description says "MUST USE when reviewing ClickHouse schemas, queries, or configurations." According to that description, the skill contains 31 rules that must be checked before any recommendations are given. It also tells Claude to always read the relevant rule files and to cite specific rules. For Sara, the citing instruction fits what she asked for, since advice is meant to name the rule behind it. The plugin's own summary line mentions 28 rules, while the skill's description gives 31.